Request headers stored as a `Map<String, List<String>>` go through one conversion step before a Claude Managed Agents (beta) webhook is unwrapped in Java. The map is copied into the Anthropic Java SDK's own header type, and the result is set on the parameters for `client.beta().webhooks().unwrap(...)`.

```java
var headers = Headers.builder().putAll(requestHeaders).build();
var event = client.beta().webhooks().unwrap(
    UnwrapWebhookParams.builder().body(rawBody).headers(headers).build());
```

The two imports sit in neighboring packages: `UnwrapWebhookParams` is in `com.anthropic.core`, and `Headers` is in `com.anthropic.core.http`. The `rawBody` value must not be re-serialized.